`narrative.md` is what makes a headless `/claude-api hillclimb` run on a Claude-powered app readable afterward. The status table, which is the per-round record, sits on disk at the top of the file. A user or a resumed session can open the file directly or view it in the full viewer's NARRATIVE panel, which renders it. Either route shows the state of play in one screen, provided the file is kept current.